**Q: I'd love to show how well my demo performs, and I have some numbers from an internal evaluation. Can those go in my write-up for the Claude Code playground repo?**

They can't. One item in the pre-flight checklist for anthropics/claude-code-playground, kept at `_template/PREFLIGHT.md`, reads: "No customer data, internal metrics, internal benchmarks or evaluation results." Numbers from an internal evaluation fall under that line, so they have to stay out of the entry. The same item excludes customer data. Contributors work through the checklist for every entry before opening a pull request, and a published transcript has to be read end to end and checked for this material too. When a contributor can't give this item a clear yes, the checklist says to stop and ask.